**Q: My understanding is that Mike Krieger stopped testing his Python-to-TypeScript port once his seven comparison scenarios passed. Is that accurate?**

No, he went a step further. In that migration, Krieger, co-lead of Anthropic Labs, first compared the port with the Python original on 7 real-world scenarios. After that, Claude designed its own end-to-end test suite and ran it autonomously overnight, fixing what broke and re-running, four nights in a row. Anthropic says this caught the "paper cuts," small problems, that no scenario list would have predicted. Anthropic's July 2026 article reports that its recent migrations used Claude Fable 5, Claude Opus 4.8 and dynamic workflows.